**Q: What does the consensus table in the S&P Global earnings preview cover? Only revenue and EPS, or more?**

It covers more than those two. On page 2 of the earnings-preview-beta template, in the S&P Global plugin of anthropics/financial-services, the consensus estimates table has four columns: Metric, Consensus, Our Estimate and y/y Change (year over year). The fixed rows are Revenue, Diluted EPS, Gross Margin and Operating Income. Gross margin's change is given in basis points, while the other three use percentages. Below these come 2-3 company-specific KPIs (key performance indicators), with comp sales, eComm growth and membership revenue as the template's examples. The table's source line credits Kensho and S&P Capital IQ.